**What happens to shared Claude Code data after an organization withdraws**

An organization that has been voluntarily sharing Claude Code sessions with Anthropic can end its participation whenever it chooses. Withdrawing does not cancel the retention period for what was already shared, because Anthropic keeps previously provided data for up to two years. An organization should take this exit rule into account before it joins the Development Partner Program, the name of this optional sharing arrangement.